**All I want to ship is one skill. I made a folder in org-plugins with just a SKILL.md in it, figuring that's enough, and Claude Desktop acts like it isn't there.**

A plain `SKILL.md` isn't enough. Claude Desktop on 3P ignores a folder in the system-wide `org-plugins/` directory that lacks the manifest `.claude-plugin/plugin.json`. The one exception is a folder whose top-level `SKILL.md` declares `agents` or `mcpServers` in its frontmatter.

To distribute a single skill, wrap it in a plugin that has a `plugin.json` and put the skill at `skills/<name>/SKILL.md`:

```text
org-plugins/
└── code-reviewer/
    ├── .claude-plugin/
    │   └── plugin.json
    └── skills/
        └── security-review/
            └── SKILL.md
```